**Using one model for a project without affecting other chats**

To have new work in a project use a particular model while unrelated chats stay as they are, a user of a third-party (3P) Claude Desktop deployment needs only to choose it in the right spot. Effort and Thinking are saved per model as well. This applies to projects on the user's computer and dates from v20.12914.0 on 2026-12-31. The spot to make the choice is the message box on the project's page.